The Northwind Media "Community Content Policy", a sample document in the content moderation recipe of Anthropic's claude-cookbooks repository, is laid out as numbered clauses under four headings: Conduct, Privacy, Spam and promotion, and Reviews. Every clause names a kind of content and calls for removing it or flagging it for review. Clause 3.1, for instance, reads "Primarily promotional content is removed." Clause 4.1 says that a product review showing signs of an undisclosed paid or incentivized origin is flagged for review.